**429 or 529 on a Claude request with a JSON output schema**

*New to this. I added a JSON schema to my Claude API call and got a 529 before the model generated anything. Another time it was a 429. Did I write the schema wrong?*

The fix for these two is to retry later. With structured outputs, the API compiles your JSON output schema, and it can return a 429 or 529 error during that compilation, before Claude runs.

A rejected schema looks different: it comes back as a 400 error, and you resolve it by removing unsupported features and any nonstandard keyword that the error names. For a 429 or 529 at this stage, wait and send the request again.